Claude Managed Agents webhooks, which are in beta on the Claude API and Claude Platform on AWS, include three memory store events. `memory_store.created` fires when a store is created, whether you create it or an Anthropic-operated process creates it by cloning one of your existing stores. `memory_store.archived` fires when a store is archived, though archiving an already-archived store a second time produces no event. `memory_store.deleted` fires on deletion, and that includes deleting a store that had been archived earlier.